**Mandatory tool call on step one: will Claude plan before it?**

*Our agent has to call a lookup tool at the start, so we require it through `tool_choice`. With adaptive thinking enabled in the Messages API, I'd guess Claude still works out a plan first. Right?*

That guess is wrong. Adaptive thinking normally lets Claude choose, request by request, whether to reason. A forced call removes that option for the response in question. When `tool_choice` forces a call, the call is what the response opens with, and the response contains no thinking.

Check your model as well, since some models reject forced tool use. Adaptive thinking starts over with every request, so the missing thinking concerns the forced response itself. In a tool loop without forcing, Claude can think before the first call, after any result, or not at all.